Looking up how a refused turn is represented in Claude Managed Agents means opening the session events part of the Claude API reference, `beta/sessions/events`. A refusal there ends the turn and is detected through `stop_reason.type` or `stop_details.type`. Two schema names in that part of the reference cover the subject: one is `beta_managed_agents_session_refusal`, and the other is `beta_managed_agents_session_refusal_stop_details`.